**`agent_with_overrides` with a prompt file on `ant beta:sessions create`**

`agent_with_overrides` is the `type` of the agent object used to start a Managed Agents session with an overridden system prompt. When the override is stored in a file, the Anthropic CLI (`ant`) needs the whole object as a flag value, where the `@` reference is replaced by the file's contents (`...` stands for the agent's ID):

```sh
--agent '{type: agent_with_overrides, id: ..., system: "@./prompt.txt"}'
```

The same reference under `agent.system` in a stdin body is not loaded, and the path is sent as text.